Wrong expected answers put a ceiling on the accuracy an eval can measure, and that ceiling has nothing to do with the model. The problem is common: a non-trivial share of labels in public benchmarks is routinely wrong or arguable. Working out the answers independently for about ten sampled tasks tests whether the labels hold up. That is the "Ground-truth labels are correct" check of the eval-audit-and-sweep skill in the `anthropics/cwc-workshops` repository.